A patent research assistant draws on three slow sources: the firm's own `scan_prior_art` tool, a docket service reached through the MCP connector, and one of Claude's server tools. The developer wants Claude to keep talking with the attorney while any of them works.

Async tools on the Claude Messages API cover only the first source. The application answers a slow call at once with a `tool_result` block whose `status` is `"running"`, sends the real result later, and declares the wait tool in `tools`. This works when Claude calls a custom tool directly. Server tool calls and MCP connector calls, which the API runs, can't be async. Neither can calls that Claude's code makes through programmatic tool calling.

All three features can still share a request with async tools, with limits. For example, while one of their calls is unfinished, the `user` message can contain only `tool_result` blocks.